Building a chat application, migrating a project, and onboarding an agent on Claude Managed Agents (beta) are three tasks that Claude Code handles with language-specific documentation and current API patterns and best practices. The first can be asked in ordinary words, such as "Build a streaming chat UI with the Claude API in TypeScript". The other two have subcommands: `/claude-api migrate this code base to the latest Claude Opus model and re-tune effort` and `/claude-api managed-agents-onboard`. Behind all three is the bundled `claude-api` skill.